Claude Haiku 5.5 has prompt caching prices that depend on prompt length. For prompts up to 100,000 tokens, a million tokens cost $0.10 as base input, $0.125 as 5-minute cache writes, $0.20 as 1-hour cache writes, $0.01 as cache hits and $0.50 as output. For prompts over 100,000 tokens, the corresponding Claude API prices are $0.50, $0.625, $1, $0.05 and $2.50.